`environments.WorkPollerOptions` configures the Go SDK's work poller for a Claude Managed Agents self-hosted worker woken by a webhook. `BlockMs: param.Null[int64]()` makes polling non-blocking, `Drain: true` ends it when the queue is empty, and `AutoStop: param.NewOpt(false)` leaves stopping to the item handler. Run the drain in a goroutine off `context.Background()`.

```go
environments.NewWorkPoller(ctx, client, environments.WorkPollerOptions{
	EnvironmentID:      environmentID,
	EnvironmentKey:     environmentKey,
	BlockMs:            param.Null[int64](),
	ReclaimOlderThanMs: param.NewOpt[int64](2000),
	Drain:              true,
	AutoStop:           param.NewOpt(false),
})
```